Forced `tool_choice` in the Claude API means either `{"type": "tool"}`, which makes Claude use one particular tool, or `{"type": "any"}`, which makes Claude use one of the provided tools. Support depends on the model. Claude Haiku 5.5, with model ID `claude-haiku-5-5`, accepts both forms. Claude Opus 5.5, Claude Sonnet 5.5 and Claude Fable 5.1 do not accept them and reject the request with a 400 error.